**Q: Long inputs, one Claude call per task, effort barely matters. Where will the cheapest config be?**

Likely among the lower model tiers. An input-heavy, single-shot, effort-flat workload is the exception class in an eval-driven Claude cost search, because per-token price dominates its cost.

The search procedure stays the same. It is a staircase walk over a grid of model tiers (rows) and effort levels (columns): step down a tier when a cell passes your quality floor, and step up in effort when it fails. You still enter at the usual cell, the highest cost-plausible new-generation tier at low effort, where cost-plausible means projected cost has not ruled the tier out. Your expectations are what change: plan on stepping down tiers quickly, and budget your eval repeats for the bottom rows.